Batch processing, as a content moderation technique on the Claude API, means placing multiple user messages inside the context of one prompt and asking Claude to assess which of them should be moderated. Its purpose is to reduce costs. The technique suits situations where real-time moderation isn't necessary, such as comments that can be collected first and reviewed together afterward. Instead of sending one API call for every message, the application sends a group of messages in a single prompt and receives one assessment that covers them.